**Q: I've been adding `:master` variants for Zoom account scopes. Data Requests should have them too, shouldn't they?**

They aren't listed that way. The granular OAuth scopes reference in the partner-built Zoom plugin, in Anthropic's knowledge-work-plugins repository, shows the Zoom Account Data Requests endpoints with `:admin` scopes only and gives no `:master` variant. Creating a data request, whether for export or deletion, uses `data_request:write:request:admin`. Cancelling a data deletion request uses `data_request:delete:request:admin`. Listing data request history uses `data_request:read:history:admin`. This differs from the neighbouring Dashboards and Information Barriers tables in the same file, where every endpoint appears with both the `:admin` and the `:master` suffix.